**Templates and catalogue rows outside the prompt**

Letter templates and parts catalogue rows stay out of the prompt in the latency cookbook's auto-claims eval, because the assistant fetches them with the `get_template` and `lookup_parts` tools. The manual that does go in the system prompt was taken from the cost optimization cookbook in the Claude Cookbooks and extended in three places: a settlement procedure (Section 9), the assistant's three tasks (Section 10), and a parts catalogue (Appendix A). The eval built on this manual is the `desk_agent` package.